A sports analytics engineer has searched every network rule that her script can fetch, and none mentions the statistics provider. Still, saving a secret for that provider keeps failing because a rule blocks the host.

The error is `credential_host_restricted` (status `400`) from the Claude Tag API, which is in beta for Claude Enterprise organizations only. It means that a domain entry, which the message calls a network rule, blocks one of the credential's hosts or its token endpoint, and that entry can sit in any Bundle. Her search has a blind spot: the API leaves Bundles that Claude Tag manages out of its list, so her script never reads their entries.

Her next place to look is claude.ai. If the entry doesn't appear there either, she asks her Anthropic account team.